Less than a day is how long Brendan MacLean needed to add long-wanted features and refresh a page layout with CSS, which he had previously only ever employed designers to produce. The work followed setup documentation that a skilled LabKey developer created using Claude Code. He had stopped adding features three years earlier, when its maintainer was lost. The component was the nightly test management module for the MacCoss Lab's Skyline software, written in Java within the LabKey Server scientific data web portal.